**Q: Regional sales report came back with test accounts in it, even though my Agent Skill says to exclude them. How do I fix that?**

A rule written in a Skill can still be missed by Claude B, the instance using the Skill for real work. Share the current `SKILL.md` with Claude A, the instance that helps refine it, and describe what you saw:

```text
I noticed Claude B forgot to filter test accounts when I asked for a regional report. The Skill mentions filtering, but maybe it's not prominent enough?
```

Review what Claude A recommends. It might suggest reorganizing so that rules are more prominent, using stronger language such as "MUST filter" instead of "always filter," or restructuring the workflow section. Apply the refinements, then test Claude B again on similar requests.